Raj administers Claude for a university's research office. He wants feedback from the grants team only, during the month after a big deadline, and he doubts busy staff will open a separate form sent by email.

Claude Enterprise in-app surveys give him that control. Admins can customize or remove questions, and they choose who receives a survey, when it runs, and where it appears. Members don't have to go elsewhere to answer: they see the survey as a short card after a reply in the tool they're already working in. Raj can trim the questions to the ones he cares about, send the survey to the grants team, schedule it for the month he has in mind, and pick where it shows up.